**The trust dialog outside a git repository in Claude Code v2.1.207 and later**

The trust dialog has to be accepted before Claude Code v2.1.207 or later applies the allow rules in `.claude/settings.local.json` for an untrusted folder outside a git repository. Working out that a folder isn't inside a repository means running git, and Claude Code holds that check until you accept the dialog. Run `claude` in the folder and accept it. Your home directory and any other configuration home are exempt, so they don't wait for the dialog.